**Q: Getting a 403 when I GET a Claude Tag Slack channel. How do I find out which problem it is?**

Read `error.details.error_code` in the response body, because the status alone doesn't separate the cases. The Claude API's beta Get Slack Channel endpoint (`GET /v1/organizations/claude_tag/slack_channels/{id}`) has four error codes, and all of them use HTTP status 403:

- `api_key_scope_missing`
- `claude_tag_writes_not_enabled`
- `compliance_configuration_restricted`
- `organization_level_scoped_api_key_required`

Log that field, or branch on it, in your error handling. These four are not the only possible failures: like any method, this endpoint can also return the Claude API's general HTTP errors, so keep a fallback path for responses that match none of the codes.